**I heard Claude's OpenAI-compatible endpoint quietly drops things it can't handle. So audio and file parts just get skipped?**

Not these two. The OpenAI SDK compatibility layer of the Claude API does ignore most unsupported fields without an error, but audio and file inputs are rejected outright. A request that includes an `input_audio` content part or a `file` content part returns a 400 error, because the layer supports neither kind of input.

Strip those parts from your messages before sending a conversation through the layer, or exclude such cases from your comparison run. If the files are PDFs, look at the native Claude API, whose full feature set includes PDF processing.